Connecting an organization's own approval tool to Claude spend limit decisions is possible for admins of Claude Enterprise organizations. The connection rests on two abilities being reachable by API: managing the spend limits of members, and approving or denying requests for higher limits. Both are offered through the Claude Enterprise Admin API.